**Style guide: error messages for an internal Claude Tag tool**

Our admin tool wraps the Claude Tag API, the Claude Enterprise-only beta for managing Claude Tag in Slack. When an ID causes a failure, the message should tell the user whether to fix its form or check what it points to. The wording below assumes that the beta header was sent.

**`400` on an API-issued `id`.** The value isn't a valid identifier of its kind. Name the expected prefix: `capp_` for `{bundle_id}`, `btgt_` for `{target_id}` (a Bundle target), `apc_` for `{credential_id}` (a Bundle credential), `apr_` for `{domain_id}` (a domain entry). Each matches the `id` on that resource.

**`400` on a Slack-issued ID,** in a query parameter or under `slack` in a body. Write: "Check the first letter, use only capital letters and digits after it, and stay within 32 characters."

**`404` on a well-formed ID.** List the possible causes for the kind of resource:

| Resource | Suggested message |
| --- | --- |
| Channel or workspace | "This ID matches none of your organization's channels or workspaces." |
| Bundle | "No such Bundle exists, or another organization owns it." |
| Bundle target | "This target is on another Bundle, was detached, or names a channel or workspace no longer set up in Claude Tag." |
| Credential or domain entry | "The Bundle in the path doesn't hold this item." |

Never tell users that a Bundle `404` is their only mistake. A well-formed request receives that `404` even when it has other errors, so correcting the Bundle ID can reveal further problems.